To try out a freshly configured workspace, a developer on a recruiting platform plans to replay yesterday's real conversations through it, since they are the handiest sample. A few invented prompts are the right choice here.

The workspace is on Claude Models on Google Cloud (Anthropic managed), and Enterprise Frontier Safeguards (EFS), a beta feature, was just turned on with the company's bucket selected for storage. The rule until that selection takes effect is to send only test requests with no sensitive data. The reason is that Sealed Safety Data, which EFS is set to store in the bucket, might reach Anthropic-managed storage in the meantime.

So the developer writes harmless prompts, such as a request to summarize a fictional job posting, and sends those to the new workspace. Production conversations stay on the existing workspaces for now.